**Troubleshooting: Claude answers, but was Idira SWA federation used?**

**Setup.** A workload uses the Anthropic Python SDK with Workload Identity Federation, exchanging a JWT-SVID (a short-lived JWT from Idira Secure Workload Access, or SWA) for an access token.

**Symptom.** Requests succeed, yet the **Authentication events** tab in the Claude Console, where token exchanges are listed, shows nothing for them.

**Cause.** The SDK authenticated with some other credential.

**Fix.** Remove these two variables from the workload's environment and retry:

```bash
unset ANTHROPIC_API_KEY ANTHROPIC_AUTH_TOKEN
```

**If the retry returns `401` `authentication_error`.** Open the same tab to read the failure reason, then look at the token's claims where the workload runs. The method depends on how the token is obtained.

With spiffe-helper, which stores the token in a file, `jq` decodes it:

```bash
jq -rR 'split(".")[1] | gsub("-";"+") | gsub("_";"/") | @base64d | fromjson
 | {iss, sub, aud, lifetime: (.exp - .iat)}' "$ANTHROPIC_IDENTITY_TOKEN_FILE"
```

With a token provider, a function that fetches the token from the SWA Agent, set `SPIFFE_ENDPOINT_SOCKET` and use py-spiffe:

```python
from spiffe import JwtSource

with JwtSource() as source:
    svid = source.fetch_svid(audience={"https://api.anthropic.com"})
```

Pad `svid.token.split(".")[1]` with `=`, base64url-decode it, and read `iss`, `sub`, `aud` and `exp - iat`.

**If SWA issues no token.** A host shell or debug container outside the node group's policy is not issued a JWT-SVID. Where Python can't run, send a test call and read the claims on the **Authentication events** tab.